`IZoomVideoSDKShareAction*` is the object, passed to the `onUserShareStatusChanged` callback in the Zoom Video SDK for Windows, that represents one specific share stream. The key takeaway of the Zoom plugin's screen share guide is to always get the share canvas from this object and never from the user object directly. The guide names `user->GetShareCanvas()` as the cause when a share is not visible.

```cpp
// CORRECT
void onUserShareStatusChanged(..., IZoomVideoSDKShareAction* pShareAction) {
    pShareAction->getShareCanvas()->subscribeWithView(...);
}

// WRONG
user->GetShareCanvas()->subscribeWithView(...);
```